Every month, an accountant at a staking business watches thousands of near-identical reward entries flow toward the company's ERP system. He would rather book one line per day or per month, but he doesn't know which groups of entries to combine.

The `tres-rollup-rules` skill, part of the TRES Finance plugin for Claude Code, is built for this job. It analyzes the organization's sub-transaction patterns in TRES Finance and identifies groups of repetitive transactions. From that data it proposes rollup rules: rules that consolidate matching sub-transactions into one aggregated entry per interval, either daily or monthly, for cleaner ERP integration.

The same skill manages rules that already exist. He can ask it to list his current rollup rules or to delete one. It requires the TRES Finance MCP connector.